How long does an object of Sealed Safety Data last in a customer-owned Google Cloud Storage bucket under the Enterprise Frontier Safeguards (EFS) beta? It's removed once it has passed 28 days old, with age counted for each object. An administrator shouldn't shorten, extend, or otherwise edit the mechanism responsible, which is the set of lifecycle rules on the bucket itself.